A developer who works in several repositories may want Claude to see the commits, branches, pull requests and issues of all of them. Giving Claude that view of real Git and project management context, across every repo the person works in, is the job of a plugin named GitKraken. It is listed in the Claude plugin marketplace.